**`session.start` as the place to register mod commands and tools**

The `session.start` hook is where a Claude Code mod registers the two things it can add to a session: commands, which the user runs, and tools, which Claude calls. Claude Code waits for this hook before the first prompt, so anything registered there is available from the first turn. Commands go through `$.command.register` and tools through `$.tool.register`, where `$` is the mods API passed to each hook. A JavaScript example:

```javascript
on('session.start', async ($, e, next) => {
  await $.command.register({ name: 'standup', description: 'Summarize what changed today', argumentHint: '[days]' })
  return next(e)
})
```